**Q: Isn't `system` in the Anthropic Python SDK always a string? If so, how is anyone attaching `cache_control` to a system prompt?**

`system` accepts a plain string, but it also accepts a list of text blocks, and the list form is what manual prompt caching uses. A text block is a dictionary with `"type": "text"` and a `text` value, which gives the `cache_control` key somewhere to live. To cache a system prompt manually in the Claude API, wrap it like this:

```python
response = client.messages.create(
    model="claude-opus-5-6",
    max_tokens=16000,
    system=[{"type": "text",
             "text": "You are an expert on this large document...",
             "cache_control": {"type": "ephemeral"}}],
    messages=[{"role": "user", "content": "Summarize the key points"}]
)
```

Even a single block goes inside the list. With no `ttl` set, the entry's time-to-live is the default 5 minutes.